Gardening advice from a plant-shop assistant built on Claude Managed Agents should draw on five horticulture sites, which the developer listed in `allowed_domains` on the agent's `web_search` tool. Results arrive from only three of them.

The organization's own settings may explain the gap. Managed Agents sessions follow the web search settings on the **Capabilities** page of the Claude Console. They began following the **Allow web search** setting on October 6, 2026, and the web search domain restrictions on October 14, 2026.

The agent receives only the search results that both layers allow: the organization's domain restrictions, and the `allowed_domains` or `blocked_domains` list on the agent's `web_search` tool. Listing a site on the tool cannot override the organization's restrictions. The developer's next step is to have an admin check whether the Capabilities page permits the two missing sites.